Jam's MCP, by the account of Jam's Claude Marketplace listing, does away with three chores. A developer no longer needs to type reproduction steps by hand, to copy and paste stack traces, or to share a screen. The listing's own wording is "No hand-typing repro steps, no copy-paste stack traces, no screen-share drama." It names the result as well: developer tools get instant context, and the developer stays in flow.